`urn:ietf:params:oauth:grant-type:jwt-bearer` is one example of the grant type that a self-hosted Claude Managed Agents server can send when it swaps a callback's signed assertion for a short-lived model gateway token. The value goes in `inference.credentials.exchange.grant_type`, and the OAuth endpoint that receives it goes in `inference.credentials.exchange.token_url`; no exchange is complete without the pair. To request scopes, separate them with spaces in `inference.credentials.exchange.scope`. For a multipart request instead of the default `form`, set `inference.credentials.exchange.encoding` to `multipart`. These keys apply only with the `oauth_exchange` supplier.